**Our team reviews everything in pull requests. Can a Claude Managed Agents agent live in git, and what do the files look like?**

Yes. Agents and environments are version-controlled definitions that you sync with the `ant` CLI's `ant apply` command (2.18.0 or later).

- `agents/<name>.md` defines the agent. Its YAML frontmatter holds `name`, `model`, `tools`, `mcp_servers` and `skills`, and its Markdown body is the system prompt.
- `environments/<name>.yaml` defines the environment, the sandbox configuration that agents can share.

There is one exception. If the agent will use an environment that already exists, write no environment file, because applying one would create a second environment. Leave it out of the `ant apply` command and use the existing `env_...` ID wherever an environment is named.